A game-studio engineer named Luca writes a listener class so his Windows app can hear back when Zoom sign-in finishes. Visual Studio refuses to create an object from it, saying the class is still incomplete.

The error is `C2259: 'AuthServiceEventListener': cannot instantiate abstract class`, and its note can name the missing member, such as `IAuthServiceEvent::onNotificationServiceStatus`, as abstract. A class stays abstract until every pure virtual method of its interface is implemented. The Zoom plugin in Anthropic's knowledge-work-plugins repository says in its Windows Meeting SDK checklist to implement all of them: 6 methods for `IAuthServiceEvent` and 9 for `IMeetingServiceEvent`. That count includes methods that sit inside `#if defined(WIN32)` blocks, which must be implemented too. Luca counts the methods in his class against those totals and adds the ones he skipped.